**Setting `ref` and `sha` together**

When a `github`, `url`, or `git-subdir` plugin source in a Claude Code marketplace sets both `ref` (a branch or tag) and `sha` (a commit), Claude Code checks out the commit. On most git hosts, including GitHub, GitLab, and Bitbucket, installation therefore succeeds even after the branch or tag is deleted upstream, provided the commit is still reachable from the repository. Servers that don't support fetching commits by SHA, such as AWS CodeCommit, require that the `ref` still exists and that the pinned commit is reachable from it.